**Change ticket: add scope `export` and a new agent to a Keycloak realm**

*System:* a Keycloak realm that accepts workload authorization grants from a self-hosted Claude Managed Agents deployment. The operator has already set up their server.

*From the operator:* issuer URL `https://agents.example.org`, agent ID `AGENT_ID`, tenant ID `TENANT_ID` (both placeholders), scope `export`.

**Part 1: the scope**

- Create a realm role that contains no other role. It stays out of the default roles and out of all groups.
- Create a client scope named `export`, with **Include in token scope** on and an **Audience** mapper that has the MCP server's URL in **Included Custom Audience**. This realm has no introspection client.
- Assign the role on the client scope's **Scope** tab. Without it, every agent would get `export`.
- Add the client scope to the deployment's client as optional.
- Give the role to any existing users of agents that have `export`, then run the role removal test.

**Part 2: the agent**

- Create a user in no group and assign it the role for `export` on **Role mapping**.
- Open **Identity provider links** and link the deployment's provider with these values:

```
Username: AGENT_ID
User ID:  wimse://agents.example.org/issuers/TENANT_ID/agent/AGENT_ID
```

**Reviewer's notes**

**User ID** holds the grant's `sub`, so the bare agent ID is wrong there. The value starts from the issuer URL, with `wimse` substituted for `https`. The usual middle part is `/issuers/default/agent/`. This ticket shows `TENANT_ID` in that position because the operator gave a tenant ID for the agent. With no tenant ID, the value would be `wimse://agents.example.org/issuers/default/agent/AGENT_ID`.